# Decision guide: picking a `self-hosted-sandboxes/` variant

The `self-hosted-sandboxes/` quickstart in Anthropic's claude-quickstarts repository runs Claude Managed Agents sessions on hardware you control. A self-hosted environment is a work queue: a host process polls it with the environment key and starts one short-lived Docker container for each session it claims. The variants change the sandbox, the worker or the trigger.

- **For the plainest starting point,** use `docker/`, the all-CLI baseline.
- **For memory that syncs back,** use `docker-memory/`. It runs the Python SDK worker in the container, so each session mounts a memory store at `/mnt/memory` and syncs it back. A per-session token keeps the environment key out of the containers.
- **For parallel sessions over one large dataset,** use `archil/`. It replaces the containers with Archil persistent sandboxes that all mount one SEC EDGAR disk, so parallel analyst sessions work on 70 GB of filings in place.
- **For policy confinement,** use `openshell/`. Its NVIDIA OpenShell sandboxes are each confined by a `policy.yaml` to a filesystem allowlist and six routes on `api.anthropic.com`. Like `docker/`, it is all CLI. It pipes the per-session token to `ant beta:worker run` over stdin, so the environment key stays on the host.
- **To start sandboxes without a poller,** use one of five variants that start the sandbox from the `session.status_run_started` webhook. They target Cloudflare Containers, a Cloudflare Worker with no container, Daytona, Modal, and Vercel Sandbox.

The five webhook variants share one agent and one environment. Both are created by running this command from `webhook-demo/`:

```
ant apply .
```